A request that should carry a vaulted secret to `api.notion.com` from a Claude Managed Agents session can fail even though the credential lists that host. The agent also has to be able to reach the domain, and the environment decides that, through `unrestricted` networking or an entry in its `allowed_hosts`. The reverse gap fails too: a reachable host gets no secret unless the environment-variable credential permits it, which for a `limited` credential means listing it in `networking.allowed_hosts`.